`BetaAbstractBrowserToolset20260801` is the beta base class in the Anthropic Python and TypeScript SDKs that you subclass to build a driver, the code that operates a browser for Claude's browser use tool. A driver doesn't depend on the SDK's tool runner. You can write the agentic loop by hand: put the driver in the request's `tools`, then answer every member call, such as `navigate`, with the driver's `tool_result` method (`toolResult` in TypeScript). Such a loop has to stop at a turn's first failed call.

```python
response = client.beta.messages.create(
    model="claude-opus-5-6",
    max_tokens=1024,
    tools=[browser],
    messages=messages,
)
result = browser.tool_result(call)  # once per member call
```